The eval-audit-and-sweep guide calls for a small check after an eval harness has been patched to pass thinking or effort. Run two or three tasks with the knob on and again with it off, then see whether output-token counts or latency actually differ. This comes before launching the full grid of model and parameter combinations. If the numbers do not differ, the guide says the parameter is probably being dropped somewhere in the call chain.